**Can I always read Claude's thinking from `content[0]` and the answer from `content[1]`?**

Fixed indexes will fail on some Claude API responses. When Claude thinks, its thinking blocks lead the `content` array, placed before any `text` or `tool_use` blocks. The count varies, though: a response may contain zero thinking blocks, a single one, or several back to back. If you use server tools, additional thinking blocks can also appear after a tool result inside the same response, so they aren't confined to the top. Each thinking block contains one of two things, either reasoning or a single progress update. Loop over `content` and check each block's `type` rather than assuming positions.